**Pre-resizing and rescaling: two methods for oversized images**

Pre-resizing and rescaling are the two ways to use Claude's pixel coordinates when an image exceeds a model's limits in the Claude API. Pre-resizing means shrinking the image yourself to the size Claude would process, sending that version and using the coordinates unchanged on it; this is the most reliable method. Rescaling means sending the original, letting the API downscale it and converting the returned coordinates afterward. Marking the full-size original after pre-resizing still requires scaling the coordinates up by the ratio of original to resized dimensions.